**Making the alert fire on purpose**

Hannah, a technical writer who uses Claude Code on her docs repository, configured a desktop alert for the moments when Claude is waiting on her. She would like to see it work now, without sitting through a long task and hoping it appears.

Her alert is a Claude Code `Notification` hook, a shell command that runs when Claude is waiting for input or permission. A permission request is therefore a convenient trigger. The test has three steps:

1. Press `Shift+Tab` until the status bar shows `⏸ manual mode on`.
2. Ask Claude to do something that requires permission.
3. Switch away from the terminal.

A desktop notification should then arrive. If Hannah still has the hooks browser open from typing `/hooks`, she presses `Esc` first to return to the CLI.